The research preview of MCP tunnels leaves a recognizable page when the Claude Enterprise organization has no access to MCP tunnels: in **Organization settings > Tunnels**, the tunnel shows neither a **Connect tokens** section nor a banner. No upgrade procedure is chosen at this stage. The organization asks its account team for access to MCP tunnels, and afterward opens the tunnel's page again to see which starting point it shows.